Grounding, in a Claude support chatbot, means tying each response to the information that was provided. Fact-checking mechanisms and citations accomplish this, and their purpose is to reduce hallucination. Anthropic's cookbook covers citations at https://platform.claude.com/cookbook/misc-using-citations. A second, distinct guardrail is cross-checking information, which verifies that the agent's responses align with your company's policies and with known facts.